One response from the Claude Messages API can contain calls to several tools at once, which is known as parallel tool use. An application that prefers to process calls one at a time can ask Claude for no more than a single tool call per turn. In the Python SDK, the request argument looks like this:

```python
tool_choice={"type": "auto", "disable_parallel_tool_use": True}
```

The setting responsible for the limit is `disable_parallel_tool_use`, placed inside `tool_choice` on `client.messages.create`.